On her first attempt to manage agents on Amazon Bedrock with Terraform, a freelance developer named Sofia sees the run halt. Her shell still exports a Bedrock key from an earlier client job.

That key is the cause. With `platform = "bedrock"`, the Anthropic Terraform provider stops if `AWS_BEARER_TOKEN_BEDROCK` is set, because Claude Managed Agents doesn't accept an Amazon Bedrock API key. Sofia has to unset the variable before running again.

For authentication on Bedrock, the provider uses the AWS default credential chain, or the AWS profile named in the `aws_profile` argument. It also compares those credentials with `aws_account_id` and stops if they belong to another account. Since Sofia works across several clients' accounts, she sets `aws_profile` to the profile for this client and confirms that `aws_account_id` matches it.